**A coworker says our company was already approved for self-hosted Claude Managed Agents, but I can't find the download. What am I missing?**

Check which organization you're in. Access belongs to a Claude Console organization, so if you're a member of one that already has it, sign in to the Claude Console at https://platform.claude.com and switch to that organization. Then reload the self-hosted Claude Managed Agents documentation page. If it turns out that your organization doesn't have access after all, you request the download by contacting your Anthropic account team. Once you have access, the guide "Get started with self-hosted Claude Managed Agents" covers starting a server and running a first session.